**Reporting a problem with an artifact created alongside file creation**

If a React app, SVG, markdown document or other artifact doesn't come out right while Claude's code execution and file creation capability is enabled, you can report it from the chat itself. The same route works for general feedback on how artifacts behave now that Claude creates them in its computing environment. Use the thumbs up/down functionality in your conversation with Claude to send either kind of report.